Sofia loves the anatomy explorer Claude built, but browsing isn't testing her memory. She has started retyping its contents into flashcards by hand, and her wording is already drifting from the app's.

Follow-up prompts in the same Claude conversation cover this. She can ask for a quiz mode that shows a description, has her identify the structure, tracks accuracy and shows which systems she struggles with. She can ask for more body systems or a more detailed brain view. Companion materials can come from the same data too:

```
From the anatomical data in this explorer, generate a printable PDF
study guide organized by system, plus Anki-compatible flashcards
I can import. Keep the terminology and clinical correlations
consistent with what's in the app.
```

The app and study materials then share one source of truth.